Before approving an automated research agent, a security architect asks how it handles outside material. It will read industry reports and company documents that nobody at his firm wrote, and it also queries market data and writes files.

The `market-researcher` managed-agent template in Anthropic's GitHub repository anthropics/financial-services treats third-party reports and issuer materials as untrusted, and it splits the work into three isolated tiers.

The first tier, `sector-reader`, is the only one that touches untrusted documents, and it has just `Read` and `Grep`. The second tier is `comps-spreader` together with the orchestrator; it holds the read-only CapIQ and FactSet connectors and does not touch untrusted documents. The third tier, `note-writer`, is the Write-holder and does not touch them either. The result is that the tier reading outside material has neither data connectors nor the `Write` tool.